**Resuming a conversation the server can no longer continue**

Your own copy of the conversation is what gets an agent running again when the Claude API can't continue its message thread (beta header `message-threads-2026-08-12`). Clear any `cache_control` breakpoints from older messages, and drop a response whose stop reason was `schema_enforcement_failed`. Then submit the whole history along with `system` and `tools` under `"thread": {"type": "create"}`. The `id` of that response becomes `previous_message_id` for the next turn. This procedure is called a replay, and it answers the 404 error `thread_not_found`.